# Questions administrators ask about overseeing Claude for Outlook

**Will activity from the Claude for Outlook add-in show up in our Enterprise audit logs?**
No. The add-in is not included in Enterprise audit logs.

**Does that mean the Compliance API misses it as well?**
It does not, because the two are separate features. When an Enterprise organization has the Compliance API enabled, Claude for Outlook sessions are included. Nothing extra needs to be set up, and the existing Compliance Access Keys apply.

**Can we send telemetry to our own tooling?**
Enterprise organizations can. They route audit telemetry from the add-in to their own OpenTelemetry collector, which integrates with a SIEM (security information and event management system) or an observability platform.

**We are on the Team plan. Do we get audit export?**
Observability and audit export are not available on Team, nor on Pro or Max.

**What should we configure on the Microsoft side?**
Apply appropriate Microsoft 365 permissions and Conditional Access policies for the add-in.

**Are there mailboxes where the add-in isn't recommended?**
Yes. It is not recommended for mailboxes containing privileged or regulated data unless appropriate organizational controls are in place.

**What should we tell users?**
Ask them to review drafted replies and invites before sending, paying particular attention to recipient lists. For high-stakes conversations, they should compare thread summaries with the cited source emails. Anything leaving the organization needs human oversight, and client-facing or counterparty drafts should be read first. The add-in is also not recommended as a replacement for a person's judgment about which emails matter or how to handle a relationship.